The Claude Code for Data Engineering webinar prompted a one-off request at Anthropic: an account executive asked business development rep John Albert to find accounts in his book that would be interested in attending. Albert, recounting this on August 7, 2026 when the webinar was upcoming, had no skill for the task and said a prompt was enough. Claude checked usage data and CRM history across the book, scored each account against the team's ideal customer profile (ICP), and flagged the best fits with contacts worth inviting.